# Decision Guide: Next Steps After Claude Delivers a Dashboard or Deck

Once the Claude app has built an Excel dashboard and a PowerPoint presentation from program data, the right next move depends on what is missing.

**If you have seen only the chat preview, open the files first.** The preview shows basic structure, while formulas, color-scale conditional formatting, frozen header rows and typography are visible once the files are downloaded and opened. Working with the real files is also how you spot what to improve.

**If the structure is right but details need work, refine iteratively.** The first version is a foundation, and specific requests improve it round by round. Try "Tighten the spacing on the trend analysis tab" or "Add a chart showing donor acquisition cost over time."

**If you want to know which communities you serve most effectively, request a demographic breakdown.** Stay in the same conversation and ask for another analysis sheet that splits satisfaction and completion rates by age group and zip code.

**If one program deserves closer attention, request a deep dive.** Claude can generate a separate PowerPoint for a single program, for example one that shows its quarterly trends and participant testimonial themes.

**If the numbers lack outside comparison, use Research mode.** Claude's Research mode can look for sector benchmarks, which are comparison figures from similar organizations. A nonprofit might ask for donor retention rates in its budget range, average gift sizes for similar mission areas and program satisfaction scores. Claude can then be asked to place those benchmarks on the existing charts as reference lines.